**Q: I wrote a paging loop for Claude token usage. Now I'm adding cost data. Do I need different paging logic for that endpoint?**

No, one loop covers both. Anthropic's legacy Usage and Cost API, which is supported for Claude Console organizations, pages large datasets identically on `/v1/organizations/usage_report/messages` and `/v1/organizations/cost_report`. Each response carries two fields: `has_more`, which says whether more data remains, and `next_page`, the value to send with the next request. After the initial request, check `has_more`. While it is `true`, request again using the most recent `next_page` value, and stop when `has_more` comes back `false`. A shared helper that takes the endpoint and query parameters as arguments can serve both reports.